**I'm writing the code that hands tool results back to the Claude API. Does formatting matter much when one response contained several tool calls?**

It matters a lot. Several tool calls in one response is what the Claude API calls Parallel Tool Use, and the result-formatting rules are what keep parallel calls working. Treat those rules as requirements for the code you are writing. Parallel Tool Use also has its own execution semantics, so read how the calls in such a response are meant to be executed instead of extending your single-call logic by guesswork. If your application isn't ready for several calls at once, there is another option: parallel calls can be disabled.